**How large has this conversation become?**

A chat history grows with each turn, and so does the input sent to Claude. Before paying for the next reply, a Python application can get the token count of the current `messages` list together with the `system` prompt for a chosen model. The figure arrives in the `input_tokens` field, and the SDK method that returns it is `count_tokens` on `client.messages`.

```python
count = client.messages.count_tokens(
    model="claude-opus-5-6",
    system=system,
    messages=messages,
)
print(f"Next request input: {count.input_tokens} tokens")
```